Your Anthropic account representative is the starting point when you want human access by Anthropic staff recorded for all workspaces in your Claude Platform organization. After your request, Anthropic reviews eligibility and, if you meet the criteria, enables the capability at the organization level. From there you receive `anthropic_access` activities through the Compliance API. Be aware that neither the API nor the Claude Console lets you switch this capability, Access Transparency, off.